**The `tool_result` message**

A `tool_result` block carries the output of a client-side tool back to the Claude API. In Anthropic's Python support chatbot, the application first appends Claude's full response content as an assistant message. It then appends a user message containing the `tool_result`, whose `tool_use_id` is the `id` of the `tool_use` block that requested the tool.

```python
self.session_state.messages.append(
    {"role": "assistant", "content": response_message.content}
)
self.session_state.messages.append(
    {
        "role": "user",
        "content": [
            {
                "type": "tool_result",
                "tool_use_id": tool_use_id,
                "content": f"{result}",
            }
        ],
    }
)
```